**How do I save a Zoom raw frame as a PNG using OpenCV?**

Pack the three planes into one matrix, convert it to BGR, and write it out. For a `YUVRawDataI420` frame from the Windows Meeting SDK, the Zoom plugin's raw video capture guide builds a single-channel matrix with `height + height/2` rows. It copies Y (brightness) at offset 0, U at offset `width * height`, and V at offset `width * height * 5/4`:

```cpp
cv::Mat yuvImage(height + height/2, width, CV_8UC1);
memcpy(yuvImage.data, data->GetYBuffer(), width * height);
memcpy(yuvImage.data + width * height, data->GetUBuffer(), width * height / 4);
memcpy(yuvImage.data + width * height * 5/4, data->GetVBuffer(), width * height / 4);

cv::Mat bgrImage;
cv::cvtColor(yuvImage, bgrImage, cv::COLOR_YUV2BGR_I420);

std::string filename = "frame_" + std::to_string(frameNumber) + ".png";
cv::imwrite(filename, bgrImage);
```